A podcast-hosting company is launching a transcript search product and creates a second Anthropic organization for it under the existing account. The developer notes in the launch plan that prompts won't be stored, since the first organization already has that arrangement.

The note is premature. Zero data retention (ZDR), under which Anthropic does not store prompts and responses at rest after a response returns (legal and misuse exceptions aside), is enabled per organization. It does not automatically apply to new organizations created under the same account.

To get it for the search product, the developer asks the Anthropic account team to enable ZDR for the second organization. A third organization would need the same step later, because each new one is enabled separately. Until the account team has done so, the launch plan should treat the new organization as lacking ZDR.